Turns that follow each other without a pause made both 5-minute options cheaper than the longer duration in Anthropic's measurements. Triaging 20 issues on Claude Fable 5.2 took $2.18 USD per session with the 5-minute prompt cache, or $2.23 when `max_tokens: 0` keep-alive requests refreshed it. On Claude Fable 5.1 those two figures were $2.42 and $2.29. The highest bill on each model, $2.66 on Claude Fable 5.2 and $3.09 on Claude Fable 5.1, belonged to the 1-hour prompt cache.